**Upgrade memo: Claude Opus 5.5 to Claude Opus 5.6 on Microsoft Foundry**

**Context.** Our planning tool runs Claude Opus 5.5 on Microsoft Foundry (hosted on Azure). It depends on per-message effort, the beta Messages API feature in which an empty `system` message with `output_config.effort` changes the effort level for later turns while the cached prefix keeps matching.

**Finding.** Claude Opus 5.6 is not listed for this feature under Azure hosting. That list has five models: Claude Opus 5.5, Opus 5, Sonnet 5.6, Sonnet 5.5 and Haiku 5.5. No Fable or Mythos model is on it. Switching to Claude Fable 5.2 would not help, because its coverage is identical to that of Opus 5.6: the Claude API, Google Cloud, Foundry hosted on Anthropic, Amazon Bedrock (`bedrock-runtime`) and Claude Platform on AWS. Both models are missing from Azure-hosted Foundry and from the other Amazon Bedrock offering.

**Option 1: change hosting.** Microsoft Foundry (hosted on Anthropic) shares the widest list with the Claude API and with Claude Models on Google Cloud, both Anthropic managed and Google managed. Its ten models are Claude Fable 5.2 and 5.1, Mythos 5.2 and 5.1, Opus 5.6, 5.5 and 5, Sonnet 5.6 and 5.5, and Haiku 5.5.

**Option 2: keep the model.** Claude Opus 5.5 is the single model supported for per-message effort on every listed platform, including both Foundry hostings, both Bedrock offerings and Claude Platform on AWS.

**Recommendation.** Stay on Claude Opus 5.5 for as long as the tool is hosted on Azure, and plan the move to Opus 5.6 together with a move to Anthropic hosting.